A genealogy research helper keeps a large set of family records in the Claude API's prompt cache. Its developer notices that loading a new family's records uses up a lot of per-minute input capacity, while follow-up questions about them use very little.

That pattern follows from how the default input tokens per minute (ITPM) rate limit is counted. It includes only uncached input:

- `cache_creation_input_tokens`, the tokens being written to the cache, count.
- `input_tokens`, the tokens after the last cache breakpoint, count.
- `cache_read_input_tokens`, the tokens read from the cache, do not count.

The first request writes the records and draws on ITPM. Later requests that read them from the cache draw only for their uncached tokens. For capacity planning, add `input_tokens` and `cache_creation_input_tokens`; the ITPM limit is effectively higher than the number first suggests.